**Region and price for the faster Claude 3.5 Haiku on Bedrock at launch?**

At its launch on December 3, 2024, the faster version of Claude 3.5 Haiku in Amazon Bedrock, powered by AWS Trainium2 chips, was available in the US East (Ohio) Region via cross-region inference. Anthropic offered it at $1 per million input tokens and $5 per million output tokens. This version is the one with latency-optimized inference, which was in public preview then, and the Region and prices given here describe that launch date.